**Is there a way to control Claude Tag in Slack programmatically yet?**

Yes. On October 23, 2026, Anthropic announced the Claude Tag API, which lets an organization manage the Slack settings of Claude Tag from code. Claude Tag's configuration, including whether Claude is turned on in a given Slack channel, can now be handled from the organization's own systems. The release came out in beta, it is offered to Claude Enterprise accounts, and Anthropic listed it for IT teams and admins. At launch, the account type it covered was Enterprise, and the surface it applied to was Slack.